A crowdfunding site rewrites campaign blurbs with the Claude API. Its 200 reference blurbs were all generated by a model, and the team cannot spare anyone to write replacements from scratch.

Scoring by similarity to those references rewards imitating the model that wrote them, whether or not it was right. An eval audit offers two remedies. The first changes the scoring: prefer a rubric (a list of criteria that an output is graded against) or a pairwise judge (a grader that compares two outputs) over reference similarity. The second checks the references: have a human verify a sample of them first, before relying on them. The developer chooses a rubric covering the funding goal, the deadline and the absence of invented claims. One limit remains in force: model A's outputs are never the gold when the question is A vs B.